How short a month-end close can be is set by one chain of steps. In a typical case the chain starts with cash, accounts payable and accounts receivable entries, moves to subledger reconciliations and then balance sheet reconciliations, continues through the tax provision and draft financials, and finishes with management review and the hard close. Anthropic's `close-management` skill, in the finance plugin of the knowledge-work-plugins repository, calls this sequence the critical path and presents it as typical.